**How do I tell whether a tool call came from Claude's code or was just an ordinary call?**

Check the `caller` field. When you use programmatic tool calling on the Claude API, meaning Claude runs code in a code execution container and that code invokes your tools, `caller` is what confirms that a given call was programmatic.

The distinction affects how you reply. While programmatic calls are pending, your response message may contain only `tool_result` blocks, with no text content even after the results. Regular client-side tool calls do allow text after the tool results. Inspecting `caller` while debugging therefore also tells you which formatting rule applies to the call in front of you.